"Not everybody on the team needs to understand these concepts, like skills and behavior and memory," said Asana Chief Product Officer Arnab Bose. In his account, one or two experts configure an agent correctly and the rest of the team benefits from then on. A writing agent, for example, would have Asana's communications team as editors and admins because that team holds the pen on voice and tone, leaving Bose able to draft with it but not to change how it behaves. He called this separation of using and training Asana's AI teammates, its AI agents, intentional.